**On Claude Models on Google Cloud (Anthropic managed), I keep hitting a 403 with `Permission 'UNKNOWN' denied`. I've been granting broader IAM roles with no luck. Which one am I missing?**

You aren't missing a role. That particular message means Google Cloud doesn't offer the route you requested, so no IAM role will resolve it. Examine the request's path instead.

On this platform, Google Cloud checks every request before passing it along to Anthropic. For a 403 without the `Permission 'UNKNOWN' denied` wording, verify two things on the Google Cloud side:

1. `claude.googleapis.com` is enabled on your project.
2. The IAM role held by the caller allows the request.